Last week a graduate student named Mei linked her Google account to Claude. Today she opens a new chat to ask about her advisor's comments on a thesis chapter, and she assumes she must go through the Google sign-in again.

She doesn't. Claude's Gmail connector is connected once, from the connector settings, and Claude can then use it in any conversation where it is turned on. What Mei needs is the switch in the conversation itself:

1. Select **+** at the lower left of the message box.
2. Find **Gmail** under **Connectors** or **Plugins**.
3. Turn it on.

With Gmail on, she can ask a question that needs her email, such as what her advisor wrote about the chapter, or ask Claude to write a reply.